**Deciding which policy counts behind a gateway**

A platform team at a software company delivers `code` settings from a Claude apps gateway. Their lead, Nkechi, also maintains restrictions in Claude Desktop on third-party (3P), and she wants a written, deliberate answer on whether those restrictions still apply in Code, the app's embedded Claude Code interface.

In a session that gets the gateway's `code` settings, those settings are the administrator policy. The key `parentSettingsBehavior` controls what happens to Claude Desktop's policy values, and in such a session it defaults to `"merge"`. Nkechi should set it in the `code` settings and not rely on the default. She has two choices:

* `"merge"` keeps Claude Desktop's policy values.
* `"first-wins"` drops them.

If she keeps them, she also sets `"merge"` in the Claude Code managed settings on each device, since a session that starts without the gateway's `code` settings follows the device's settings.